Work that Claude began in Slack before a secret changed doesn't stay on the old secret. Within about a minute, Claude Tag switches to the replacement, in-progress work included. Because the switch can take that long, the outside service should keep accepting the earlier secret for a few minutes before you revoke it. This timing describes a rotation made by updating a Claude Tag Bundle credential through the Claude Tag API, a beta that only Claude Enterprise organizations can use.